**The missing environment variable warning in Claude Code MCP configs**

The missing environment variable warning fires when a `${VAR}` reference in an MCP server's configuration names a variable that isn't set and has no `:-default`. Claude Code names the variable in `claude mcp list` output and `/mcp`, and still loads the server with the `${VAR}` text unexpanded. Set the variable or add a fallback:

```
${VAR:-default}
```

One exception produces no warning: in a remote server's `url` and `headers`, some credential variables read as empty instead.